A fourth-year doctoral student faces his thesis committee on Tuesday and his own lab group on Friday, and he suspects one presentation will not suit both. Skill 9, the Meta-Framework of the scientific-problem-selection skill in Anthropic's bio-research plugin, gives separate advice for each meeting, drawn from documents made in its numbered skills.

For the committee, he presents the 3-slide deck (Skill 8), walks through the decision tree (Skill 5), discusses risk mitigation (Skill 2) and shows parameter flexibility (Skill 4), meaning which project parameters are fixed and which can float. He is also advised to demonstrate thoughtful planning.

For the lab meeting, he uses the elevator pitch (Skill 8), shows decision tree updates (Skill 5), discusses the latest adversity and his response to it (Skill 6), and gets input on parameter strategy (Skill 4).